**"This isn't a disclaimer": the corporate-legal plugin on its limits**

The cold-start-interview skill of Anthropic's corporate-legal plugin (anthropics/claude-for-legal) explains to non-lawyer users why outputs are framed as research for attorney review and why Claude pauses before consequential steps. Its wording is "This isn't a disclaimer." The skill describes the handling as the plugin knowing what it is good at, namely research, organization and structure, as distinct from licensed legal judgment about the user's specific situation, which a tool can't give. It adds: "A few hours of a lawyer's time at the right moment is usually cheaper than the mistake."